Two listed Model Context Protocol (MCP) servers have frustrated Samir, a freelance data analyst. The first one connects to his spreadsheets but mangles dates and sometimes times out. The second does not work at all. He assumes both should be pulled from the listing.

The moderation policy of the official MCP Registry, currently in preview, treats the two cases differently. Low-quality or buggy servers are not removed, so the date-mangling server stays even though it is annoying. Non-functioning servers, the completely broken ones, are removed, which puts the second server within the removal criteria. The reasoning is that the registry prefers to stay open and push moderation to subregistries, downstream registries that may apply policies of their own. Because active moderation is limited, Samir may still see the dead server listed until it is taken down.